Cache diagnostics is the Claude Platform tool for checking that a cached prompt prefix survives a change to your requests. Use it after each token-trimming change, such as turning on tool search, context editing or automatic compaction. These levers interact with the prompt cache and with one another, and some of them saved no money in Anthropic's measurements. The right way to evaluate a lever is by its net effect on cost.